A clinical operations manager has notes on who monitors the sites, how records are kept and what happens to leftover samples, but no idea where each belongs in the protocol. Section 10.1 of the NIH/FDA protocol template in Anthropic's clinical-trial-protocol skill (anthropics/healthcare) sorts them.

Titled Regulatory, Ethical, and Study Oversight Considerations, it has 12 subsections in this order: informed consent process, study discontinuation and closure, confidentiality and privacy, future use of stored specimens and data, key roles and study governance, safety oversight, clinical monitoring, quality assurance and quality control, data handling and record keeping, protocol deviations, publication and data sharing policy, and conflict of interest policy.

Her monitoring notes go in 10.1.7, record keeping in 10.1.9 and stored samples in 10.1.4. Section 10 then finishes with 10.2 Additional Considerations, 10.3 Abbreviations and 10.4 Protocol Amendment History.